Terraform users can restore the IAM roles of a customer-owned Amazon S3 bucket for Enterprise Frontier Safeguards (EFS, in beta) themselves. The apply command is in the header of the bucket's Terraform file. Run it again in the same folder as before, with the same region and values. If you don't have that folder, contact your Anthropic account team at once.